Priya builds machine images for a logistics company. Her team wants Claude Code sessions to run on its own Linux VMs as a systemd service, and she needs a list of what to bake in ahead of time.

To run a Claude Code self-hosted runner as a systemd unit behind the self-hosted Agent Proxy (public beta), she builds the VM image first. It should include:

* the `claude` user and `/workspace`
* the egress rule, which limits what the runner can reach, with its unit enabled and its kernel settings
* Claude Code
* the Agent Proxy's certificate authorities (CAs)
* the SSH setting that denies the runner's user
* the runner unit

When a colleague later asks how to get a newer Claude Code onto these machines, the answer is to rebuild the image. The hosts entry and the runner's secret aren't on this list, because they're added at each VM's first boot.